**Permissions and storage in the Cloverleaf integration for Claude**

The Cloverleaf integration for Claude is permission-scoped, according to its Claude marketplace listing. This means Claude only surfaces people and insights that the user is already allowed to see in Cloverleaf. The listing also states that no conversation content is stored. Cloverleaf applies the permission scope to everything in the integration, which supplies coaching based on colleagues' personality and strengths assessments.